**CLAUDE.md Management: An Overview**

CLAUDE.md Management is a plugin in the Claude marketplace, listed at claude.com/marketplace/plugins/claude-md-management. Its subject is the CLAUDE.md file, which the listing treats as a project's memory: the written context that Claude draws on when working in a codebase. The listing sums up the plugin in one line: "Tools to maintain and improve CLAUDE.md files - audit quality, capture session learnings, and keep project memory current."

That line names three jobs. The first is auditing, which means judging how good the existing files are. The second is capturing learnings, which means recording what was found out during a working session. The third, keeping the memory current, is the result that the first two serve.

According to the listing, the plugin's purpose is to keep project memory "fresh and effective", so that Claude has the context it needs to work efficiently in the codebase. The plugin pursues that purpose with two tools. A skill named claude-md-improver carries out the audit, and a command named `/revise-claude-md` handles the capture of session learnings.

The marketplace listing also displayed an install count, which stood at 287,247 installs, along with a link for viewing the plugin's source.